**A shell-exported `ANTHROPIC_BASE_URL` and background sessions**

`ANTHROPIC_BASE_URL` exported only in your shell reaches a Claude Code background session (agent view, research preview), with the exported `ANTHROPIC_CUSTOM_HEADERS` and credential, only if the supervisor, which stops and restarts session processes, was started from a shell exporting the same LLM gateway. Even then it applies only when you:

- background your own session with `←` or `/background`
- dispatch into the directory you're in
- wake a stopped session in that directory by attaching or replying
- restart a session in that directory with `claude respawn`

The forwarded gateway applies to that session's running process only and is never written to disk.